Can one feature of an app name its backup models in the request while the rest lets the SDK handle retries? The maintainer of an astronomy club's website wants exactly that. Its member chat runs on a Claude client with client-side fallback, the beta SDK middleware that retries refused requests on a list of models. A new observing-report writer should use the `fallbacks` request parameter.

Both can live in one application, provided that they use different clients. Send the report writer's requests from a client with no middleware, and leave the member chat on the client that has it.

Sending `fallbacks` through the client with the middleware doesn't work: the two do the same job, and the SDK raises an error before the request goes out. If a second client isn't wanted, remove `fallbacks` from the request.